A game studio's dialogue-writing service has fired off test calls, yet its developer notices that the configuration file still names the workspace from last quarter. Those calls are aimed at the wrong place.

On Claude Models on Google Cloud (Anthropic managed), Enterprise Frontier Safeguards (EFS, in beta) is turned on per workspace. It applies to every request to every model in a workspace where it is on. For that reason, the setup test requests must use the ID of the new EFS workspace.

The same ID belongs in every later request that EFS should cover, so it is more than a testing detail. The developer puts the new workspace's ID in the test calls first. Once the setup check is complete, she also puts it in each production service that the studio wants under EFS.